**Telling an agent which lookups are always needed and which are not**

Not every tool has to run on every task. For an insurance claim, an agent can be told that some evidence is needed each time, while repair estimates, damage photos and extra documents matter only when the verdict turns on them. The always-needed group here consists of the claim itself, its policy, the claim history and the fraud score, all retrieved before deciding. This separation of mandatory from conditional tool calls is written into the system prompt of the example claims-adjuster agent in the Claude Cookbook's "Cost Optimization on the Claude API" guide.